An epidemiologist has tried asking Claude for statistical help, but he hesitates to paste in his dataset, cannot tell how a given number was produced, and still steers each step by hand. He wants structured practice on all three problems.

The Claude Academy course AI Fluency for Scientists (beta) has learning goals that match them. By its end, a learner can get help with the analysis of sensitive data while not sharing the data itself. The course also teaches how to request answers that can be checked, with code, assumptions and sources laid out. Its third goal is handing off an entire workflow and testing whether the result deserves trust. The course is meant for working life scientists, needs no AI experience, and consists mostly of hands-on exercises in Claude.